**Design note: a weekly digest of organization changes**

*Goal.* An operations team wants one weekly summary of provisioning, seat and API key changes. The data comes from the Claude Compliance API activity feed, `GET /v1/compliance/activities`.

*People section.* The digest groups SCIM activities by `user_id`, a required string on all three lifecycle types. A `scim_user_created` activity is shown as "provisioned", `scim_user_updated` as "updated" and `scim_user_deleted` as "deleted". The update type defines no list of changed attributes, so its line states only that an update took place.

*Seats section.* Two types feed this part. The feed records `seat_tiers_purchased` when seat tiers are purchased or upgraded on a subscription. Its `item_allocations` field maps item type to quantity and describes the desired allocations, so the column is titled "desired allocation". Because the map can be absent or `null`, the line falls back to the event alone. The feed records `seat_tier_changes_cancelled` when scheduled seat tier downgrades are cancelled. That type defines no allocation data, and the digest prints it as a plain event.

*Keys section.* A `scoped_api_key_updated` activity means that a scoped API key was renamed or had its activation state changed. The digest identifies the key by `api_key_id` and prints one row for each entry in the optional `updates` array. An entry's `type` is `"activation_state"`, `"name"` or `"unspecified"`, and both `previous_value` and `current_value` are strings, so they are displayed as text.

*Collection.* A page with fewer than `limit` activities does not signal the end of the feed. The collector stops only when `has_more` is `false`.